A database migration helper built on Claude Sonnet 5.5 works through many tool calls in one turn. Halfway through, it sometimes has to show the engineer a SQL snippet character for character, or ask which of two tables is authoritative. The progress notes shown in the interface are summaries, which is too loose for a snippet or a precise question.

For exact text partway through a long turn, give Claude Sonnet 5.5 a tool for sending the user a message, and have the application display what the model passes to it. Tell the model to reserve that tool for content of this kind, such as code or a question it needs answered. Timing of the declaration matters: include the tool in the first Claude API request of the session, so the `tools` list (`Tools` in C# and Go) doesn't change later.